**Q: Our prompt cache hits fell off after we began choosing effort per request by rewriting `output_config` at the top level. Could that be related?**

It could well be. When the top-level effort value differs from one request to the next in a conversation, all or part of the prompt cache can be invalidated. The preferred alternative on the Claude API is per-message effort, in beta on select models such as Claude Sonnet 5.6. Hold the top-level value constant, send the `mid-conversation-output-config-2026-07-01` beta header, and append a `role: "system"` message with empty `content` and the new level in `output_config.effort`. Everything ahead of that message is the same as what you sent before, so the cached prefix continues to match.